The opening `Message` object of a Claude Messages API stream has no content yet, but under a beta header it holds an additional array. A developer who includes `thinking-binding-controls-2026-08-01` as a beta header on the streaming request should look inside the `message_start` event, where the `Message` object carries the array named `input_transformations`.